Live session text in a freshly created database is readable by any PostgreSQL role, because every role is able to connect to it. This matters during a self-hosted Claude Managed Agents restore, where the backup is loaded into a new database named `<database>_restored`. To match the protection of the existing database, reapply its settings, where it has them, immediately after creation: the restrictions on `CONNECT` and the default privileges.